**Why a drafted AI policy says "AI-assisted" and omits model names**

Specific models will change, so a policy clause that names them goes stale. The phrase "AI-assisted" avoids that problem, and "automated or AI-assisted decisions" lasts longer than a technical description of the system. The argument behind both choices is that the AI field moves quickly, AI policy text dates unusually easily, and vague language ages better than specific commitments. That position, and the drafting preference built on it, come from the language quality standards of `policy-monitor`, a skill in anthropics/claude-for-legal's `ai-governance-legal` plugin.